**Q: `git push` fails inside OpenShell although GitHub REST calls work. Should the agent just propose `protocol: tcp` or `tls: skip`?**

It should propose neither. NVIDIA OpenShell's policy advisor guide (v0.1.2) tells the agent not to propose `protocol: tcp` or `tls: skip`, since those choices bypass application-authority inspection. If a task requires native TCP or a raw TLS tunnel, the agent asks an administrator to add that access explicitly. On the push itself, the guide says a failing push with `git` is a separate L4 or protocol-specific path from GitHub REST API access, so the agent should propose it separately.